Anyone collecting OpenTelemetry data from Claude Code who finds `tool_parameters` absent from `tool_result` events should check the environment. As of version 2.1.85 (March 26, 2026), that field became gated and required an opt-in. The opt-in is an environment variable named `OTEL_LOG_TOOL_DETAILS`, and the value that opens the gate is `1`.